A bad assumption or a missing piece of context is best caught before someone spends money, makes a health decision, cites a claim or commits to a plan on the strength of an AI answer. Confident, well-structured writing is especially likely to be accepted at face value, which in most cases does no harm. That reasoning is the rationale Anthropic gives for a Claude skill that inserts a small, gentle moment of reflection for answers people will act on, while staying out of the way of the answer itself. The skill is discernment-nudge, published in the anthropics/skills GitHub repository.